**Memory tool: what is it good for?**

*Claude API memory tool. What would I use it for?*

Three use cases stand out for the memory tool, which lets Claude keep files that persist between sessions:

- **Project continuity.** An agent working on a project over multiple sessions can maintain the project's context from one session to the next.
- **Applying past lessons.** What Claude learned from earlier interactions, decisions, and feedback can be carried into new tasks.
- **A growing knowledge base.** Claude can build up a body of knowledge over time.

If your need fits one of these, the tool is available on Claude 4 and later models. Your application supplies the storage and runs the file operations that Claude requests.